A travel site's refund agent finishes most cases in a handful of steps: look up the booking, check the fare rules, reply. The team expected reuse of repeated context to shrink the bill dramatically and is puzzled by a modest saving.

Short sessions explain it. Prompt caching pays each time cached tokens are read again, and a brief session offers few rereads. In Anthropic's set of 79 tasks run as Claude Managed Agents sessions on Claude Haiku 5.5, the median session had 4 requests. Most input tokens arrived as tool results on the second or third request, so they were read from the cache only once or twice. The caching factor, meaning uncached token cost divided by cached token cost, came to just 1.7, and a second run also gave 1.7.

The team should check its requests per session before estimating what caching will save.